**Picking a default location for the Claude Code chat panel in VS Code**

The Claude Code chat panel in VS Code can sit in the side bar or in a tab, and the location you pick from the Command Palette becomes where Claude Code opens by default. If you want a fresh conversation in a tab next to your files, run **Claude Code: Open in New Tab**. If you would rather have the panel stay in view as you work, run **Claude Code: Open in Side Bar**.